**Q: With `<script type="module">` and the CDN build of the Zoom Video SDK, `WebVideoSDK` sometimes isn't defined yet. What's going on?**

This is a race condition: the SDK may not be loaded when your module runs. The `build-zoom-video-sdk-app` skill in the Zoom plugin of Anthropic's knowledge-work-plugins repository fixes it with a `waitForSDK()` helper. It polls every 100 ms until `WebVideoSDK` is defined and rejects with "SDK failed to load" after a default timeout of 10,000 ms.

```javascript
function waitForSDK(timeout = 10000) {
  return new Promise((resolve, reject) => {
    if (typeof WebVideoSDK !== 'undefined') {
      resolve();
      return;
    }
    const start = Date.now();
    const check = setInterval(() => {
      if (typeof WebVideoSDK !== 'undefined') {
        clearInterval(check);
        resolve();
      } else if (Date.now() - start > timeout) {
        clearInterval(check);
        reject(new Error('SDK failed to load'));
      }
    }, 100);
  });
}

await waitForSDK();
const ZoomVideo = WebVideoSDK.default;
```